**Bringing a paused Managed Agents deployment out of its pause**

When a Managed Agents deployment (an agent bound to the environment, credentials, initial events and optional schedule it runs with) has been paused and should be unpaused, the Claude API offers a dedicated action for the job. Append `/unpause` to the deployment's path and send a POST request, which gives the route `POST /v1/deployments/{deployment_id}/unpause`. This operation is named Unpause Deployment, and it belongs to the beta part of the Claude API.